A first-year special education teacher has learned the basics of how AI works but hasn't changed anything about his week. Some days he double-checks every sentence it writes, and other days he checks nothing. He needs a simple way to turn what he learned into a decision.

The reflection that closes "AI capabilities and limitations," a lesson in Claude Academy's AI Fluency for K-12 Educators course, asks for exactly that. Learners name one task they will hand off to AI and one they will verify. The choice rests on understanding how AI works, from its training data to its tendency to sound confident when it is wrong. The teacher might hand off brainstorming themes for a bulletin board, where a weak idea costs little, and commit to verifying any book or curriculum that Claude recommends by confirming it exists.